A retired teacher has decided to sell her watercolor prints online. She has never set up a store, doesn't know how to get found in search results, and expects that once sales begin she will want reports she has no idea how to write.

Sidekick, Shopify's Claude-powered commerce assistant, handles both ends of that list, per Anthropic's case study on Shopify. For a new merchant, it gives guidance from store setup through SEO optimization (tuning the store for search engines) to the first sale. For reporting, it translates natural language into complex analytics queries in ShopifyQL, Shopify's query language, and it combines multiple data sources to produce contextual insights. The teacher asks in everyday English, first about setting up and later about her print sales, and Sidekick writes the ShopifyQL.